**How to take a new Agentforce agent from persona to test suite with Agentforce ADLC**

The Agentforce ADLC plugin, found in the Claude marketplace on claude.com, has three skills that apply when a new agent is being created. The order below is one way to arrange them.

**1. Design the persona.** Use agentforce-persona-generate to decide who the AI agent is. The skill covers five aspects of a persona: identity, voice, tone, behavioral style and guardrails. It works through four sequenced phases and can encode the result in either of two places, namely Agent Script (.agent files) or Agentforce Builder field values.

**2. Build and deploy the agent.** Agentforce Agent Script work belongs to agentforce-generate. According to the plugin's listing, this skill can build, modify, audit, repair, optimize, debug and deploy agents. Among its triggers are creating, reviewing or changing a .agent file or aiAuthoringBundle metadata, so it is relevant both for the first draft and for later edits.

**3. Write and run tests.** The agentforce-test skill handles structured test suites, and it does three things with them: it writes them, runs them and analyzes them. Its scope includes security tests as well as functional ones. It is meant to trigger, among other cases, when you write or modify test spec YAML (AiEvaluationDefinition) or when you run this command:

```
sf agent test create
```

If the tests point to a defect in the Agent Script, repairing and debugging are among the tasks listed for agentforce-generate.